Porting a very long source file to another language needs a very long reply, so the author of a Rust code-migration tool sets the output limit to 64,000 tokens. Nobody watches the text arrive, since it goes straight to disk, yet the plain `create()` call now returns an error.

The error comes from the Anthropic Rust SDK, which is in beta: replies with a large `max_tokens` value must be streamed, and the SDK returns an error when they aren't. No event loop is required. `create_stream()` with `accumulate()` builds the message, and `final_message()` returns it when it is finished:

```rust
let params = MessageCreateParams::builder()
    .model(Model::ClaudeOpus5_6)
    .max_tokens(64_000)
    .messages([question])
    .build();
let stream = client.messages().create_stream(params).accumulate().await?;
let message = stream.final_message().await?;
```

The tool then writes `message.text()` to the output file.